An organization that keeps both Chat and Cowork switched off in a third-party (3P) deployment of Claude Desktop should check its settings before cleaning up old keys. Release v4.16336.0 of 2026-11-03 deprecated `chatTabEnabled`, `coworkTabEnabled` and `chatAdvancedFileAnalysisEnabled`, with a cutoff for reading them of 12:00 PM PT on December 17, 2026. Deleting them in that situation enables Chat and Cowork, except when the value `off` is given to their replacement, `desktopHome`.